**Our team is a Java shop and we want to call Claude through Microsoft Foundry. I assumed Anthropic's Java SDK only covered Bedrock and Vertex besides the direct API. Am I wrong?**

That assumption is out of date. Version 2.12.0 of the Anthropic Java SDK (anthropic-sdk-java), released on 2026-01-29, added client support for Anthropic models on Microsoft Foundry, so use that version or a later one.

Three other client changes shipped in the same release. The dispatcher executor service became configurable, the `HttpRequest#url()` method was added, and the client began sending the `X-Stainless-Kotlin-Version` header. If you notice that header on outgoing requests after upgrading to 2.12.0, the SDK itself is sending it.